Because TypeScript is a superset of JavaScript, a codebase can move from one to the other gradually, file by file, and no parallel codebase is required along the way. For that reason, teams making this move mostly don't need the prompts, templates and scripts of the Claude Code Migration Kit (GitHub: anthropics/code-migration-kit-with-claude-code). The kit's README says so directly, even while calling JavaScript→TypeScript the most common migration by volume.